A new IT administrator at a museum has inherited a Claude Tag setup from a colleague who moved on. He wants to see every service login that was added to it and to spot which ones are the most recent.

The List Bundle Credentials endpoint in the beta organization API gives him that view. In Claude Tag, a Bundle holds credentials that sessions using the Bundle rely on to reach hosts and paths. He sends this request with the Bundle's identifier:

```
GET /v1/organizations/claude_tag/bundles/{bundle_id}/credentials
```

The response lists the credentials the Bundle holds, newest first by `created_at`, so the latest additions come at the start. No secret is returned, which means the list shows him what is stored but cannot be used to recover a token or password his colleague entered.